**Q: My understanding is that the agent's chat reply in the "Ship Your First Managed Agent" workshop is meant to be brief, with the full story told somewhere else. Correct?**

Correct. Under the `incident-triage-runbook` skill in anthropics/cwc-workshops, the reply ends with a one-line "Root cause:" statement that names a commit SHA, component or upstream dependency and gives one sentence on the mechanism. Everything above that line counts as evidence, and the runbook wants it brief: "Keep it short; the long version goes in the postmortem doc."

The reply therefore has two parts, a compact body of evidence and a closing verdict. The extended account belongs in the postmortem document, and the fourth part of the workshop adds file output in the form of a postmortem PDF.